**Decision guide: using the Anthropic and Accenture pilot-to-production blueprint**

Anthropic worked with Accenture on a practical blueprint for enterprise AI programs, introduced in Anthropic's article "Deploying AI from pilot to production". The questions below point to the relevant parts.

**Is it written for my role?** The blueprint is meant to help CIOs and technical leaders get AI programs from pilot into production.

**What experience stands behind it?** It draws on Anthropic's observations of enterprise deployments built on Claude and on what Accenture saw in implementations that it guided across industries and geographies.

**Nobody in my organization solely owns AI costs and outcomes. Does that matter?** Anthropic's article says it does. Without a single owner, it becomes difficult to measure success, make tradeoffs and maintain accountability as an AI program scales.

**Where do I find out who should decide what?** The guide includes a transition blueprint for this purpose. It lays out what to decide, when to decide it, and who needs to own each decision.

**How do I choose how much human review AI outputs receive?** The guide presents a four-tier oversight model, which matches human review to the risk of each output. The tiers are:

- Automated
- Sampled
- Reviewed
- Advisory

Each tier comes with example tasks and a review cadence, meaning how often the review takes place.